**Q: We're on Amazon Bedrock. An older guide I saved lists only certain platforms where one Claude model can read another's thinking. Are we excluded?**

You are not excluded, because that kind of platform list is out of date. For preserved thinking, model switches work the same way on every platform. If one Claude model reads the `thinking` blocks of another, it reads them on every platform that offers both models, and Amazon Bedrock and Microsoft Foundry are included. Claude Fable 5.1 reads Claude Opus 5's thinking, for example, so that holds wherever both models are offered. Two conditions remain. The platform has to offer both models, and the account rules of preserved thinking still apply to the replayed blocks.